**Availability of Cowork OpenTelemetry monitoring**

Cowork OpenTelemetry monitoring, which exports events about Cowork usage and activity to an organization's collector, is available for two plans: Team and Enterprise. A version requirement also applies to sessions that run on a user's computer. For those sessions, OTel monitoring requires the Claude desktop app at version 1.1.4173 or later.